**Can't my agent just connect to each MCP server directly? What do I lose?**

It can, but the cost grows with every system. An agent reaches company systems through MCP servers, and Anthropic's article "Don't let infrastructure slow down your agent build" says that without an MCP gateway (one authenticated endpoint in front of them all), each system is a separate integration with a separate approval. The article's hypothetical invoice agent calls three servers: Purchasing, Invoices and Supplier master. Connected directly, each needs its own credential, security review and audit log. You also have no single place to control which data the agent can reach, so switching from historical eval data to live production data means reconfiguring every connection separately.